`files.download`, in full `client.beta.files.download(file_id)`, returns a content object in the Ruby SDK, and the data is obtained by calling `.read` on it. For a Claude Managed Agents session file (beta), the ID comes from listing the session's files. Passing the result of `.read` to `File.binwrite` saves the file to disk, and the steps can be chained in one line.

```ruby
files = client.beta.files.list(scope_id: "sesn_abc123", betas: ["managed-agents-2026-04-01"])

File.binwrite("output.txt", client.beta.files.download(files.data[0].id).read)
```